A yoga studio manager on Canva Teams has several saved layouts, some old and some recent. She wants her feed posts built on the right one.

For Canva Pro and Teams users, the canva-creator skill in Anthropic's Small Business plugin tells Claude not to auto-select a brand template. The skill states that these users have no brand-template API access, and a wrong guess produces wrong colors and fonts. Claude instead lists the candidate templates in the owner's Canva library and asks for a choice. The skill's example includes last-edited dates:

```
I found 3 templates in your Canva library that could work for feed posts:
1. Square Post - Blue  (last edited March 2026)
2. Summer Promo - Green  (last edited April 2026)
3. Product Feature Card  (last edited Jan 2026)

Which one should I use?
```

The manager makes the selection herself.